**Testing a migration in the wrong session**

A developer upgrades an agent to `multiagent_20261001` in Claude Managed Agents (beta), enables dynamic workflows, returns to a session opened the day before, and sees no workflow run start. The update did not fail. Sessions that existed before a change of `multiagent` type hold on to the block they had, here the `coordinator` one, which has no workflow support. The new block should be tried in a session created after the `agents.update()` call.